**I put an `@path` mention in my plugin eval's prompt.md expecting the file to be attached. It wasn't. What gives?**

In a Claude Code plugin eval (v2.1.269 or later), Claude receives the body of `prompt.md` exactly as you wrote it. An `@path` mention is not expanded into a file attachment.

If Claude needs to read a file, grant it a tool for that in the `allowed_tools` field of the `prompt.md` frontmatter:

```markdown
---
max_turns: 10
allowed_tools: [Read, Glob, Grep, Skill]
---
```

The file also has to exist where Claude is working. Each run starts in an empty working directory, so either set up the workspace first or include what the task needs in the prompt text.